A JSON parser that expects complete, valid input can be the weak point in a Claude API client that reads tool inputs while they are still being written. Such a client has to handle JSON that is only partial or is invalid. This duty comes with the feature that delivers tool inputs in that manner, Fine-grained Tool Streaming.